**`compute_gene_activity(adata, peak_gene_map)`**

`compute_gene_activity` is a function in the PeakVI reference of the scvi-tools skill, in Anthropic's bio-research plugin, that computes gene activity scores from scATAC-seq peak accessibility. It requires peak-gene annotations, passed as `peak_gene_map`, a dict mapping peaks to genes. For each gene it adds up, cell by cell, the accessibility of the peaks assigned to that gene and stores the sums in a cells-by-genes array, `gene_matrix`. The return value is a new AnnData with that array as a sparse `csr_matrix` and a copy of the original `obs`.

```python
adata_gene = ad.AnnData(
    X=csr_matrix(gene_matrix),
    obs=adata.obs.copy(),
    var=pd.DataFrame(index=genes)
)
```